**Q: Someone started a Cowork session from the claude.ai mobile app. How do I fetch its transcript with the Claude Compliance API?**

A: Use the remote session endpoints. List sessions first to find the ID, then request that session's messages:

```
GET /v1/compliance/apps/sessions/remote
GET /v1/compliance/apps/sessions/remote/{session_id}/messages
```

These endpoints serve Cowork sessions started on claude.ai web or mobile. Authenticate with your existing Compliance Access Key, which needs the `read:compliance_user_data` scope. The Compliance API began returning these transcripts on August 3, 2026, in beta for Claude Enterprise organizations, and the session endpoints for Cowork and Claude Code came out of beta on August 26, 2026.